ip-novelty-search is a skill in the Patsnap IP Plugin, made by Patsnap and listed in the Claude plugin marketplace, for checking whether an invention or technical proposal is new. It compares the invention's features with the closest patents and verifies the decisive evidence. In its results, novelty and inventive step are reported separately.